A `google_client_secret` that doesn't belong to its `google_client_id` makes the Claude for Office add-in fail with a Google 401, `invalid_client`; the pair should be checked in GCP Console → Credentials. A firewall that blocks a host at the WebView layer produces `Load failed (<host>)` instead, and the fix is to allow the named host. Both messages show up in the `Raw error:` block of the add-in's error paste, the part that the `debug` command of Anthropic's claude-for-msft-365-install plugin calls the ground truth.